An empty answer can result from a setting that the Claude API accepts without complaint. Consider a routing request moved from Claude Haiku 4.5 to Claude Haiku 5.5 with its small output cap unchanged. Thinking draws on the same allowance as the reply, so the response may end once a `thinking` block is done and contain no text. The cap in question is `max_tokens`. There is room to raise it, because Claude Haiku 5.5 returns up to 128k output tokens where Claude Haiku 4.5 returned up to 64k.